A company that runs several projects against the Claude API may want them kept apart without splitting its billing or administration. The same need arises when separating environments, or one team from another. Claude Platform meets it with workspaces. After creating additional workspaces inside the organization, you assign to each one the members, service accounts, Developer API keys, and resource limits that belong there.